Users of a streaming story-writing app see a paragraph that stops mid-sentence, with a second model's text underneath it. The cut-off paragraph came from a Claude response that ended in a refusal, and the app left it on screen after retrying.

The app uses Resumable Messages (beta, header `resumption-2026-10-08`), which lets a different model handle a refused turn through a resumption token. That retry has two forms. The other model takes over when `messages` ends in all the turn's complete blocks, and it starts again when `messages` holds none of them or no block completed.

In both forms, the incomplete block, meaning the one cut off by the refusal, never reaches the other model. The new output is written with no knowledge of that fragment. The fix is in the interface: remove the incomplete block from the display.